Someone who keeps personal tasks in the Things app and wants Claude Desktop connected to it can find an extension for that purpose in the Claude marketplace. The link between the two applications runs on AppleScript automation, and the extension carries that technology in its name: Things (AppleScript). Its marketplace listing classifies it as a Claude Desktop Extension and calls Things an award-winning personal task manager.